**Recovering a repository's identifier after session creation**

An application that did not save the response from creating a session can still address that session's mounted GitHub repositories. Calling `GET /v1/sessions/{session_id}/resources` in Claude Managed Agents returns the resources along with the identifier that update calls need. The same identifier is also returned at session creation time, so either place works. Every resource has one. It looks like `sesrsc_01ABC...` and is held in the `id` field, written `ID` in Go and C#. Managed Agents GitHub access is in beta.